**I published my MCP server as `1.0.0` and spotted a typo in the description. I figured I'd just edit the listing or push `1.0.0` again. Which is easier?**

Neither will work on the MCP Registry (currently in preview). Once a server is published, its version string and the rest of its metadata cannot be changed, so the description you sent with `1.0.0` stays as it is. Republishing under the same number is ruled out as well, because the `version` in `server.json` MUST be unique for each publication of the server. To get the corrected description out, publish again with a version string you have not used for this server before.